**Q: The balance sheet comes out of Wealth.com along with the estate plan, so I figured it counts as what the plan intends. Is that how the comparison treats it?**

No, none of it goes on the intended side. The estate-and-tax-brief skill in Anthropic's Claude for Financial Advisors plugin explains that the estate platform's balance sheet shows what is on file, not what the plan intends.

The skill hands two inputs to titling-compare, the subagent that compares plan and accounts. "Intended" is the plan structure pulled in Step 2. "Actual" is the Step 4 titling and beneficiary output, plus every balance-sheet value that stands in for the custodian. Each actual value is passed as the system returned it and named with that system.